Two scripts at a property management firm edit the same saved note about building access codes for contractors. Marcus, who wrote one of them, asks whether his edit goes through no matter what the other script did, or whether he can make it depend on the note being unchanged.

By default it goes through. In the beta Memories API for Claude Managed Agents, an update to a memory is unconditional when it carries no precondition. `BetaManagedAgentsPrecondition` is the optional condition that changes this: when Marcus supplies it as `precondition` on the update, the condition must hold for the update to apply.

Currently the only supported variant is `content_sha256`, which checks the hash of the memory's current content. Marcus adds it to the script whose edits must not overwrite a change, and leaves it off where overwriting is intended.